# Review: egress values for self-hosted Claude Managed Agents on Kubernetes

A teammate proposes this change to `cma-values.yaml` to send sandbox traffic through the egress gateway, the `cma-egress` proxy that swaps credential placeholders for real secrets. On the target cluster, Amazon VPC CNI enforces network policy.

```yaml
egress:
  mode: gateway
  gateway:
    serviceIP: 34.118.224.53
    serverService: cma-server
    apiServerCIDRs:
      - 203.0.113.10/32
```

**Mode and address: fine.** `mode: gateway` is right, and `serviceIP` matches the free Service-range address chosen for the gateway.

**Missing Service name.** The block takes both `serverService` and `serverEgressService`. Copy the names that `kubectl -n cma-server get svc` lists. A new install uses `cma-server` and `cma-server-egress`, so the line to add would be `serverEgressService: cma-server-egress`.

**Other values.** Confirm that the diff keeps the `egress` values that the file already had.

**API endpoint.** Check the `apiServerCIDRs` entry against `kubectl get endpoints kubernetes -n default`, which shows the addresses and the port. In general, a port other than 443 calls for `egress.gateway.apiServerPort`.

**Amazon VPC CNI.** Because it enforces policy on this cluster, leave `apiServerPort` at `443`. The list also needs a second entry. Run `kubectl get service kubernetes -n default`, take the `CLUSTER-IP`, and add it to `apiServerCIDRs` with a `/32` suffix.

**A question outside the file.** Does this cluster's network rewrite pod addresses, as kube-proxy does with `--masquerade-all`? The gateway identifies each sandbox by its pod address and needs that address unchanged. If every request returns `503` after rollout, address rewriting is the probable cause.